Fewer tokens and a quicker reply on a simple, repetitive request are what a developer gets by having Claude answer with no reasoning beforehand. On Claude Platform, that option is called turning off thinking, and it is set on Messages API requests. It comes with three caveats. Multi-step tasks come out worse without the reasoning, many models reject the option altogether (Claude Haiku 5.5 and Claude Sonnet 5.5 accept it), and reducing effort is the change to make first.